A loan officer receives a set of month-end figures from a furniture maker applying for credit. Before reading the totals, she wants to know which accounts went into them and whether any were left out.

If the applicant prepared them with the month-end-prep skill in Anthropic's Small Business plugin, the document has to answer both questions. The skill calls this document the close packet, and it requires the packet to say what it was built from and what wasn't available. The reason is its audience: the packet gets forwarded to accountants and lenders.

She should find a list of the systems that were reconciled, including the ledger by name, and a statement of any source that was unavailable. Where the business has two ledgers connected, the packet names one as the source of record, and every total runs against that ledger.